Kwame trains newly hired associate advisors and is putting together a one-page handout. He wants to list the jobs for which the team could turn to Claude, so that new hires know what to ask for.

The marketplace listing for the Financial Advisors plugin gives him a ready outline, because it names six uses:

1. Pre-Meeting Prep
2. Post-Meeting Follow-Up
3. Portfolio Rebalance Review
4. Estate Brief
5. Tax Brief
6. Compliance Check

Two of the six surround a client meeting, one before it and one after it. One concerns portfolios, two produce briefs on estate and tax matters, and the last is a compliance review. Each use in the Financial Advisors listing comes with an example prompt written in ordinary language, so Kwame can place a sample request beside each of the six names on his handout.